One failed address should not halt a bulk contact import into TRES Finance. The intended behavior is to record the error from the failed mutation, move on to the following row, and keep gathering failures so that they all appear in the final summary. Claude receives this instruction from the `tres-import-contacts` skill, which ships in the TRES Finance plugin for Claude Code and loads contacts from CSV or XLSX files.